For a class project, a music teacher would like a small game in which players tap along to a song. The hard part is timing, since the action has to land on the beat. He wonders whether any model has managed to build such a thing. One customer says so in a testimonial on Anthropic's Claude Platform page. Working in Canva Code, Claude Fable 5.1 "built a rhythm game with real music and on-beat gameplay matched to the level it generated." The customer added that this was "something no other model we tested delivered." The comparison covers only the models that customer tried. It is the customer's report of what Fable 5.1 produced in Canva Code.